Plug and Auto-fill are the two buttons in the last column of each row of the `tres-recon-gaps` dashboard, an HTML file generated by that skill in the TRES Finance plugin for Claude Code. Plug is blue and Auto-fill is purple. Clicking either one copies a ready-to-paste prompt to the clipboard and shows the toast "Prompt copied — paste it in the Claude chat to resolve this gap." The HTML makes no HTTP requests and serves purely as a display interface; all mutations happen in Claude after the user pastes the prompt.